**Briefing: "Memory and dreaming for self-learning agents"**

"Memory and dreaming for self-learning agents" is a Code with Claude session about Claude Managed Agents. Its subject is how two things, memory and dreaming, turn those agents into self-learning systems.

*Scope.* The session description sets out the topic in one line: "How memory and dreaming turn Claude Managed Agents into self-learning systems." It then names two matters that the session walks through.

*First matter: memory architectures.* The session covers design considerations for memory architectures, that is, what to weigh when deciding how an agent's memory is structured.

*Second matter: dreaming.* According to the description, dreaming acts on memory in two ways: it verifies memory, and it enriches memory. The description also gives the timing of this work, which happens between sessions. The session walks through how dreaming does it.

*Availability.* The session's page on claude.com offers a recording through a "Watch recording" link. That page is at https://claude.com/code-with-claude/session/ldn-memory-and-dreaming-for-self-learning-agents.